# Troubleshooting: The AI Feels Like a Tool Instead of a Thinking Partner

**Symptom.** A student types one request, accepts whatever comes back, and moves on. The AI supplies answers, and the student does little thinking with it.

This entry diagnoses the situation with the AI Fluency Framework (the 4D Framework) from Claude Academy's AI Fluency for Students course.

**Check 1: Is this automation?** Having AI do the work for you is automation. Working with AI so that it adds to what you do is augmentation, which the framework ranks as the more valuable mode when you are learning. Accepting a finished answer without engaging with it falls on the automation side.

**Check 2: Is the Description complete?** Description is the framework's competency for communicating with an AI, and it spans product, process and performance. See whether your communication has left any of these aspects out.

**Check 3: Is Discernment happening at every level?** Discernment means evaluating critically, and the framework applies it to product, process and performance alike. Evaluating one level leaves the other two unexamined.

**Check 4: Is the loop closed?** Description and Discernment are meant to run as a continuous feedback and improvement loop. A single request followed by acceptance never completes that loop.

**Fix.** Describe what you need, evaluate the result critically at all three levels, use what you found to improve your next description, and repeat. This ongoing cycle between the two competencies is what transforms AI from a tool into a thinking partner.